`analysis_use_code_execution` is the hosted code execution option for the merchant agent in Anthropic's commerce-agents repository, and it applies to merchant deployments with `enable_analysis` on. It mounts this server tool:

```
code_execution_20260120
```

The Anthropic API serves that tool, and so does a Microsoft Foundry deployment hosted on Anthropic. Hosted code execution is not available on GCP Vertex AI, AWS Bedrock, or an in-house gateway.